The value of `guest_policy` is an object with a `type` field in the Claude Tag API (beta, Claude Enterprise organizations only), which configures Claude in Slack. With the type `restrict`, Claude doesn't answer while a guest is in a channel. This Python example sets it on a workspace and prints the result:

```python
client = anthropic.Anthropic()

workspace = client.beta.organization.claude_tag.slack_workspaces.update(
    "slws_011CZkZnWa7xPc3uJfZe5LgT",
    settings={"guest_policy": {"type": "restrict"}},
)

print(workspace.settings.guest_policy)
```

Channels that inherit the policy can lose Claude's running sessions when it changes.